**`stop_reason` of `tool_use` with a waiting server tool**

A previous `stop_reason` of `tool_use` points to one specific cause of the Claude API error `was found without a corresponding ... block`, once a missing tool definition has been ruled out. The user message had content after its `tool_result` blocks, which kept a waiting server tool (one whose call has no result block) from running. Send only the `tool_result` blocks, one for each client `tool_use` block.